How can a bank let an AI model near production systems without risking an outage driven by its databases? That question had to be settled before any of six planned AI experiments could run. The experiments were meant to show how AI might shift engineering time from support work to building products. The bank that set them was Capitec, in South Africa, which entered 2026 convinced that such a shift was possible.